**Two limits of server-managed settings in Claude Code**

Server-managed settings, the Claude Code policy delivered remotely from claude.ai or a gateway, have two limits administrators should know. The first is the server-managed cache: a developer's edit to that local cache can apply at startup. The second is a repository's API key: a developer who runs Claude Code with a Console organization's API key taken from a repository's settings can lose server-managed settings.